A long-running agent on the Claude Messages API may get back a paused response whose `compaction` block is empty because safeguards prevented the summary. With `pause_after_compaction` enabled on the beta `compact_20260112` threshold compaction edit, the block's emptiness means the agent should retain its original messages. Two fields identify the case: the stop reason, which is `refusal`, and the policy category, if there is one, found in `stop_details`. Java and PHP call that field `stopDetails`; C# and Go call it `StopDetails`.